Inside `anthropic-workspace-id`, a header on Claude API responses, is the ID of the workspace that the caller's API key or access token resolved to. That is the workspace the request counted against. The header is useful beside the `anthropic-ratelimit-tokens-*` headers, which show the most restrictive limit in effect and can therefore contain a workspace's per-minute token rate limit values.